Two needs come up together in a genealogy app: users should see short notes as the agent searches records, and the app should be able to slip in a temporary "say something" instruction when the notes dry up.

On the Claude API the first is thinking progress updates and the second is a turn-scoped system message, which lasts until the next user message. Both are enabled as betas, so the Python call goes through `client.beta.messages.create` and lists both names:

```python
client = anthropic.Anthropic()
response = client.beta.messages.create(
    model="claude-opus-5-6",
    max_tokens=16000,
    betas=[
        "thinking-display-updates-2026-08-18",
        "mid-conversation-system-clear-at-2026-08-21",
    ],
    tools=tools,
    messages=messages,
    thinking={"type": "adaptive", "display": "updates"},
)
```

`tools` holds the record-search tool definitions and `messages` holds the conversation. With `"display": "updates"`, thinking blocks that have text are the notes to show. A reminder joins `messages` as a `system` entry with `"clear_at": "next_user_message"`.